Setting only `chatSessionRetentionDays` leaves a gap in third-party (3P) deployments of Claude Desktop, because a new conversation that is a Cowork task is deleted by `coworkSessionRetentionDays` instead. Set the two together. This advice came with a breaking change in v4.16336.0, released on 2026-11-03. For launches after 12:00 PM PT on November 10, 2026, `standard` became the value assumed, regardless of the chat retention setting, for an unset `desktopHome`.